# Four Mistaken Assumptions About Data in Managed Agents Webhooks

A webhook delivery from Claude Managed Agents (beta) is small: it holds an event type and a resource ID instead of the full object. That compactness can suggest conclusions about data handling that do not hold.

**"The transcript disappears once the session is over."** Nothing removes it automatically. A session is a stateful resource, and its transcript persists until the developer deletes it.

**"Zero data retention can be applied to webhooks."** The zero data retention (ZDR) status of Managed Agents, webhooks included, is "Not eligible". The single exception is self-hosted Managed Agents under Legacy ZDR.

**"Webhooks have a HIPAA status of their own."** They inherit the status of Managed Agents, which is "Not eligible" and applies to all Managed Agents sub-features. Webhooks are therefore not HIPAA eligible.

**"The terms concern sessions only."** The applicable Claude API endpoints number three: `/v1/agents`, `/v1/sessions` and `/v1/environments`. Agents and environments come under the same terms as sessions, meaning no HIPAA eligibility and no ZDR eligibility apart from the self-hosted Legacy ZDR case.

An accurate one-paragraph description for a project's internal notes would read as follows. Claude Managed Agents and its webhooks are marked "Not eligible" under both listed programs, ZDR and HIPAA. The two differ in that ZDR makes an exception for self-hosted Managed Agents under Legacy ZDR, whereas the HIPAA status extends to every sub-feature with no exception listed.